**Questions and answers on the vendor-agreement-review skill**

These answers concern vendor-agreement-review, a skill in Anthropic's commercial-legal plugin (GitHub: anthropics/claude-for-legal) that checks vendor contracts against a team's playbook of standard positions, fallbacks and unacceptable terms.

*What does Claude gather before comparing any terms?*
Step 1, Orient, calls for one fast read of the whole agreement to answer seven questions: the agreement type (master services agreement, SaaS subscription, professional services, license or other); which side the company is on; the counterparty; the annual or total value, if stated; the length and renewal mechanics; the status of the data processing agreement (DPA); and whether the order form is integrated or separate. The plugin presumes the company is the customer and flags a case where it is not. The counterparty entry notes whether it is a BigCo (won't negotiate) or a startup (will).

*Why does the DPA get its own question?*
Its status is recorded as attached, referenced by URL or missing. The skill says the DPA holds the real data terms, namely audit rights, standard contractual clauses, data-return mechanics, breach-notification timing and subprocessor rights. An analysis of data protection written without reading it is therefore partial.

*How are deviations categorized?*
Every deviation is assigned one of five gap types: Missing term, Weaker than standard, Weaker than fallback, Non-standard structure or Unacceptable.

*Which findings should block a signature?*
Those rated 🔴 Critical. The level covers deal-breakers and terms on the team's "never accept" list, and the instruction is not to sign without fixing them.

*What triggers a High rating?*
A term outside the playbook's stated fallback range is 🟠 High. The skill's guidance is to push strongly and to escalate if the vendor won't move.